The CLAUDE.md file of anthropics/anthropic-sdk-typescript describes what matching the other Claude SDKs covers. Besides the shared `x-stainless-helper` values, it covers header semantics, model-visible strings, and helper shapes. The example given for a helper shape is the accumulated stream returning the non-streaming `Message`. Client-side policies are covered too, where the TypeScript SDK has them, and the example for those is the non-streaming `max_tokens`/timeout guard.